**Q: New to Claude for Manufacturing here. I think the gaps list can tell me a rate is unconfirmed without showing the number. Do I have that right?**

You do. The gaps list is the plugin's running list of what is still missing or unconfirmed from a plant's setup, and the plugin's audience rule says it carries rate names and never values. An entry looks like the plugin's own example: "burden rate — not confirmed, quote-build is running on a placeholder." That line identifies the burden (overhead) rate, gives its state and names the affected skill, `quote-build`, without the number itself.